Papermark's Claude plugin lists tools for documents and folders in addition to its data room tools. The document tools include `get_document` and `delete_document`, along with two for versions, `add_document_version` and `get_document_version`. The folder tools include `create_folder`, `get_folder` and `delete_folder`. These names appear under "Tools" in the plugin's Claude marketplace listing.